**Where does a running async call get stored, and does using a message thread change that?**

Without a message thread, async tools on the Claude Messages API add no storage of their own. The feature, in which your application reports a slow call as running and sends its result later, is eligible for zero data retention (ZDR), although restrictions apply to Covered Models.

A message thread does change the picture. Threads aren't ZDR eligible, and the thread's own retention applies to the whole conversation. Running calls are part of that conversation, so the thread's retention covers them too. The ZDR eligibility of async tools doesn't exempt a running call that sits on a message thread.